For better performance from Claude Code hooks, match the hook type to the job and cut repeated work. A quick deterministic check belongs in a command hook (one that runs bash), whereas complex reasoning belongs in a prompt hook (one evaluated by an LLM). Validation results can be cached in temp files, and I/O in hot paths should be kept to a minimum. These four measures make up the optimization advice in the hook-development skill of the plugin-dev plugin.